**I've run incident response for years, and diagnosis is only part of the job. Beyond naming likely causes, what does Claude do in the incident that Anthropic described for its "Claude Tag on-call" webinar?**

Three more things happen in the demo as Anthropic described it. Claude drafts the fix as a pull request, which a person merges. When a responder joins late, Claude briefs that person. It also has a postmortem draft waiting. All of this follows an alert firing in a Slack channel, where Claude Tag, which is Claude in Slack as a teammate, works with people approving every action.